**Why can't I open the wasted sessions in our smart report?**

*I'm an admin on Claude Enterprise. Our smart report has an Inefficiencies block with a number and a cost, but nothing opens when I try to dig in. Is it broken?*

It's working as designed. Smart reports are Claude Enterprise analyses of how a team uses Claude, and their Inefficiencies section tallies two kinds of sessions: those that ended with nothing usable, and those that were personal or off-topic. You get the count and what those sessions cost, strictly as aggregates. The section offers no per-session summaries and no drilldown, unlike a workstream, which you can click to open the sessions inside it. Note that smart reports aren't meant for evaluating individual performance or making employment decisions.